A `dispatcher.retentionDays` value above `0` is unsafe on Kubernetes deployments of self-hosted Claude Managed Agents that run 0.17.0 or earlier, since those releases can then delete files that a session still needs. Set it to `0` before upgrading to 0.20.0, and apply the change to the release that is still running. If Argo CD or a similar tool manages your deployment, make the change through that tool. Where you have paused an agent, leave the value at `0` until that agent's sessions have run again.